An API has to exist before its integration tests can be written, so Fatima has been watching one Claude Code session and manually nudging another when the first finishes. Agent teams, an experimental Claude Code feature enabled with `CLAUDE_CODE_EXPERIMENTAL_AGENT_TEAMS=1`, handle this ordering. A lead session creates tasks on a shared task list, which agents with the Task tools use, and teammate sessions work through them.

A task can depend on other tasks. Until those are completed, it shows as blocked in the list. When the teammate building the API completes its task, Claude Code unblocks the test task automatically, with no action from Fatima. Teammates self-claim only unblocked tasks, but being blocked doesn't prevent assignment: Fatima or the lead can still assign the blocked test task to a teammate.